Status codes 429, 529 and 413 from the Claude API reach a Swift app under Apple's names when it uses the beta Claude for Foundation Models package (OS 27 betas). The first two turn into `.rateLimited`, and the third into `.contextSizeExceeded`, which also covers invalid requests with `context` in the message. Exceeding the configured timeout gives `.timeout`. The ordinary prompt-too-long error stays unmapped and has a non-public type. The mapped ones are cases of `LanguageModelError`:

```swift
do {
  let response = try await session.respond(to: prompt)
  print(response.content)
} catch let error as LanguageModelError {
  // .rateLimited, .timeout, .contextSizeExceeded
} catch {
  // the usual prompt-too-long error lands here
}
```